**Q: We need a million tokens of context. Does that force us onto the expensive models like Claude Mythos 5.2?**

It doesn't. Claude Mythos 5.2, Claude Fable 5.2, Claude Opus 5.6, Claude Sonnet 5.6 and Claude Haiku 5.5 all have a 1M-token context window and 128K max output, so context size alone won't pick the model for you.

Price separates them. Per million tokens of input and output, Mythos 5.2 and Fable 5.2 cost $8 / $40. That is double Opus 5.6 at $4 / $20 and four times Sonnet 5.6 at $2 / $10. Haiku 5.5 starts from $0.10 / $0.50. These are base prices, before batch discounts or prompt caching. Mythos 5.2 also requires your organization to be verified through Anthropic's verification programs.